A pool service owner asks for messages to bring back lapsed clients and hasn't said whether she can afford any sweetener. A draft promising a discount would commit her to something she never chose.

The review-reputation skill in Anthropic's Small Business plugin tells Claude to confirm what the owner can actually honor before drafting, and never to invent a discount, credit, free service or priority slot. Its sample prompt reads:

```
Before I draft these — what's actually on the table for a win-back?

  Something like a discount or a free check-up
  A straight personal note with no offer
  A call from you rather than an email

For the four highest-value names I'd suggest the call. An email to someone
who spent USD 9,000 with you reads as a mailing list.
```

The pool owner picks what she can stand behind, with a call suggested for her highest-value clients.